**I listed our workspaces and this ID isn't there**

*A Claude API response gave me a `wrkspc_` ID in `anthropic-workspace-id`, but my List Workspaces call doesn't show it. Could it be the default workspace? How do I verify?*

It could be, since List Workspaces includes the default workspace only when you pass `include_default=true`.

For a direct check, pass the ID from the header to Get Workspace in the Admin API, authenticating with an Admin API key. If the ID belongs to your organization's default workspace, the result comes back with `"name": "Default"`. Get Workspace accepts the default workspace's ID, and that workspace cannot be renamed. Use the Admin API key for this lookup, because keys scoped to a single workspace don't work on these endpoints.